**Glossary: four error codes you can meet on a message thread**

A message thread stores a Claude Messages API conversation on the server for a short time (beta, header `message-threads-2026-08-12`). A *create* request starts it, a *continue* request adds new messages through `previous_message_id`, and a *replay* is a fresh create request with the whole conversation.

**`thread_not_found`** (404). The API can't continue the thread, and the response offers no explanation. Look for the code in `error.details.error_code` before you replay, because asking for a model that doesn't exist yields a 404 too. One avoidable cause is timing: the previous response is still being generated. A streaming client learns the response `id` from `message_start`, but it should hold that `id` until `message_stop` has arrived.

**`thread_already_continued`** and **`thread_continue_in_flight`**. When the stream of a continue request breaks before `message_stop`, the first move is to send the same request again. Either code can come back from that retry, because the connection may have failed while the server was still generating or after it had saved the response. Respond with a replay, which is safe with your exact copy. After a dropped stream that used a strict tool or a JSON output format, start a new thread rather than continuing.

**`thread_unsupported_request`** (400). A request with `thread` gets this code when it exceeds 4 `cache_control` breakpoints. The tally includes the top-level `cache_control` as one, and on every continue request it again includes breakpoints set on the create request's `system` and `tools`. Breakpoints on messages stored earlier in the thread are excluded.